**If a Claude answer comes back with a supporting quote for every sentence, is it safe to send straight to our board for a buy-or-pass decision?**

Have someone check it first. Quotes and citations belong to a set of techniques that significantly reduce hallucinations, meaning output that is factually wrong or inconsistent with the context Claude was given. The rest of the set includes allowing "I don't know", comparing repeated runs, follow-up verification prompts and limiting Claude to your documents. None of them, alone or together, eliminates hallucinations entirely. Anthropic's advice is to always validate critical information, and to take particular care when a high-stakes decision rests on it. A buy-or-pass vote is that kind of decision. The citations still help, because they make the response auditable for the person doing the checking.